"Helper2, please check the totals," wrote Dmitri's lead agent in its reply text, and helper2 did nothing. Dmitri, who builds inventory software, had expected agents to see each other's output.

In the Claude Cookbook's async multi-agent orchestration recipe (Python SDK, asyncio), plain text in an agent's turn goes nowhere. The `send_message` tool is the only way to reach other agents, and its description tells the model so. It takes two required inputs:

```python
"input_schema": {
    "type": "object",
    "properties": {
        "recipient_ids": {"type": "array", "items": {"type": "string"}, "minItems": 1},
        "content": {"type": "string"},
    },
    "required": ["recipient_ids", "content"],
},
```

`recipient_ids` is an array of strings with at least one item, so one call can address several agents, and `content` is the message string. A call with `recipient_ids` set to `["helper2"]` carries the request across, and the message appears appended to helper2's next tool result.